An organization that wants to manage Claude Tag configuration programmatically, and to block certain hand edits to it in claude.ai and Slack, must be a Claude Enterprise organization, because no other kind qualifies. The feature that serves this need is the Claude Tag API together with Claude Tag read-only mode. It is still in beta, under the beta header `experimental-claude-tag-2026-10-21`.